It is late on a Thursday, and a support engineer's new bot is supposed to post ticket summaries in Zoom Team Chat. The formatted message never displays as designed, and she is about to report that Zoom is broken.

Her own payload is the first place to look. The team-chat skill in the partner-built Zoom plugin for Claude warns that many issues that look like "Zoom didn't render my card" are just an invalid JSON shape. Its advice is to validate the payload before sending it.

The card in question is a message card, the JSON structure used by the Zoom Chatbot API. She checks hers against the expected shape: `content.head` should carry a title and an optional subhead, and `content.body` should be an array of blocks such as `message`, `fields`, `actions` and `attachments`. The skill's `references/message-cards.md` file is its component reference for closer comparison.